**Q: A coworker told me remote MCP servers are a Claude-only feature. If I learn the setup in Claude, is that knowledge useless elsewhere?**

Your coworker is mistaken. Many MCP (Model Context Protocol) clients support remote MCP servers, which are servers hosted on the internet, and Claude is one of those clients. Claude's own implementation is called Custom Connectors: you add one in Claude's settings to connect to a remote server. The menu steps you learn there describe Claude's interface, but the concepts apply broadly to other MCP-compatible clients. A remote server itself is available from any MCP client with an internet connection.